A homework-help service uses a home-made dispatcher: easy follow-ups go to a small Claude model, and hard ones jump to a larger one in the same chat. After each jump the reply is slow to start, and the tutor sometimes seems to lose the thread of its earlier reasoning.

Both symptoms match what a mid-conversation model switch does on the Claude API. A router that changes models inside one conversation starts the prompt cache over, so the conversation is read uncached, and every uncached input token adds to the time to first token. For many pairs of models, the switch also drops the earlier model's thinking.

The fix is to pick one model when the conversation begins and keep it. To treat easy and hard follow-ups differently, the developer can change effort, the setting for how many tokens the model spends. Per-message effort does so between user turns and keeps the cached prefix.